**Questions and answers about MSApps Java LSP**

*What is it, and who makes it?*
MSApps Java LSP is a Claude marketplace plugin by MSApps. It uses the Eclipse JDT Language Server (jdtls) to give Claude real-time intelligence about Java code, namely type info, compile errors, find references and go-to-definition.

*What does the Verified label on the plugin mean?*
Verified is the developer tier shown on the plugin's listing. According to the marketplace, plugins in this tier come from developers whose identity has been verified by Anthropic.

*Under which categories is it listed?*
There are two: Engineering and Code.

*Does it include a skill?*
Yes, and the skill is named java-lsp. Its description instructs Claude to turn to it any time semantic intelligence on Java source is needed.

*Which tasks does the java-lsp description name?*
It names compile errors, type info, go-to-definition, find-references and call-graph context. Four of these also appear in the plugin's one-line summary, while call-graph context appears only in the skill's description.

*Are there phrases that trigger the skill?*
The description has a "Trigger on" list, and "Java LSP" and "jdtls" are among its entries. The second of these is the short name of the language server that the plugin relies on.